One-to-one DMs with Claude in Claude Tag are handled according to whether the Slack member has connected a Claude account. If the member has connected one, the DM runs under that member's own claude.ai account. If the member hasn't connected a Claude account, the DM reaches bundles, the sets of access that an Owner or Claude Tag admin places on Slack, workspaces, and channels.